"Where is working code I can run, not just reference pages?" asked a backend engineer who learns best from notebooks and whose team tracks its work in Linear. According to the example bank of the launch-your-agent skill, collected 2026-06-14, Anthropic's official cookbooks for Claude Managed Agents are Python notebooks in the managed_agents/ folder of the anthropics/claude-cookbooks repository. They are also rendered on platform.claude.com/cookbook.

Alongside the notebooks sit a `utilities.py` file with helpers such as `stream_until_end_turn`, example data, and five integration subfolders: slack/, sentry/, linear/, cma-mcp/ and self_hosted_sandboxes/. The bank calls these cookbooks the canonical examples. The engineer can start with a notebook and its example data, then look in linear/ for the integration that matches the team's tracker.